Finance has sent Marcus, a procurement manager at a software firm, a short message: before the next budget review, explain how the company's Claude usage turns into an invoice. The firm is on a Claude Enterprise plan, and Marcus has been piecing together an answer from hallway conversations with engineers.

The resource made for this question is the Enterprise billing overview. It explains two things for an Enterprise plan: how usage is metered, meaning how it is measured, and how that usage is invoiced. Marcus can reach it through Claude Academy's "Set up and govern Claude Code" page, where the "Enterprise billing" item under "Plan your rollout" links to the overview. Its subject is the Enterprise plan specifically, which is the plan his company holds.